Are the tokens going to schemas or to outputs? That question narrows the options for a Claude Platform agent with bloated context. If `tool_result` blocks, the outputs returned by tools, are the main consumer, the candidates are programmatic tool calling (one script in place of many roundtrips) and context editing (removal of old results). If tool definitions account for the tokens, a developer can load them only on demand with tool search, or pay less for repeated ones with prompt caching, which does not reduce how many tokens are in context.